# Support Chat: Signing In to `ant` over SSH

**Developer:** I'm on a headless Linux server over SSH, using it as my dev machine. `ant auth login` wants to open a browser, and there isn't one.

**Support:** Anthropic's `ant` CLI has a flag for hosts like that. Run `ant auth login --no-browser`. It prints the authorize URL, and when you have the code, it accepts it in the same terminal.

**Developer:** Signed in. `ant models list` works, but my program using the Java SDK for the Claude API gets a 401.

**Support:** Is `XDG_CONFIG_HOME` set?

**Developer:** It is.

**Support:** Then `ant` stored your profile under `$XDG_CONFIG_HOME/anthropic`, while the Java SDK looks in `~/.config/anthropic/`. Run `ant auth status`, copy the `Config dir` value, and set `ANTHROPIC_CONFIG_DIR` to it:

```sh
export ANTHROPIC_CONFIG_DIR="<Config dir from ant auth status>"
```

The same remedy applies if the symptom is a credential error instead of a 401.

**Developer:** That fixed it. I also run Claude Code on this box with the Bash sandbox on. A colleague with that setup had to sign in again. Why?

**Support:** The login token is short-lived, and a call made inside the sandbox can't save a renewed one, so another sign-in may be needed. Check the `expires` time in `ant auth status`. After it has passed, type `! ant models list` in Claude Code before anything else calls the API.

**Developer:** What does the exclamation mark do?

**Support:** It runs the command outside the sandbox, where the renewed token can be saved.